Claude Tag gained support for Slack Connect channels in a beta that Anthropic announced in the Claude changelog on October 14, 2026. A Slack Connect channel is a Slack channel that one organization shares with another. The changelog entry carried the title "Claude Tag is now supported in Slack Connect channels" and explained that admins can let Claude answer in these shared channels. The capability is off by default.